Which outside identities need to get through? A site reliability engineer at an agriculture-advice company has to answer that for a change review. The company's Google Cloud projects sit inside a VPC Service Controls perimeter, and one of them will store the Claude prompts and responses of farm cooperatives.

That storage comes from Enterprise Frontier Safeguards (EFS, in beta) on Claude Models on Google Cloud (Google managed), and a perimeter around the setup must allow the EFS service accounts. The engineer can read the accounts from these places:

- `cms-setup/accounts.tf` in the Terraform module
- the commands that link a project
- the commands that give access to the encryption key

VPC Service Controls can block EFS setup, so a platform that uses them talks to its Anthropic account team first. The Google Cloud account team can also help.